In an internal prompt playground, a dropdown shows the available Claude models, and a detail panel opens when someone picks one. The dropdown fills correctly, but the panel's request is denied.

The two views call different routes, and Claude Platform on AWS assigns each route its own AWS IAM action in the `aws-external-anthropic` namespace. The dropdown calls `GET /v1/models`, which requires `ListModels`. The panel calls `GET /v1/models/{id}`, which requires `GetModel`. A role that holds only `ListModels` can fetch the list but cannot look up a single model.

The playground's policy needs both actions:

```text
aws-external-anthropic:ListModels
aws-external-anthropic:GetModel
```

CloudTrail treats `ListModels` and `GetModel` as Data events, its class for high-volume, data-plane operations, as opposed to Management events, which cover control-plane operations.